The list in the Claude Console is missing something. An admin at a brewery wants to shut down the link that let an inventory agent query the private keg-tracking server, but the link's name is not among the entries on screen. The brewery keeps staging and production in separate workspaces, and the Console is currently showing staging.

The link is an MCP tunnel, a research preview feature of Claude Platform that routes traffic to MCP servers in a private network. Tunnels are workspace-scoped: each belongs to the workspace that was selected when it was created. Archiving one therefore starts with choosing that workspace.

On `platform.claude.com/workspaces/default/resources/mcp-tunnels`, the admin uses the sidebar's workspace picker to switch to production, then opens the tunnel's row menu and selects **Archive**. Checking the workspace matters, since archiving cannot be reversed and immediately stops the tunnel from accepting connections.